**Spotting an incomplete tool rule when launching Claude Code**

An entry that appears not to be a whole rule triggers a warning as Claude Code starts, which lets the person launching it notice the problem in the value they passed. The warning looks at values given to three options: `--tools`, `--allowedTools` and `--disallowedTools`. It was introduced on November 16, 2026, with Claude Code 2.1.326.